The `/debug-zoom` skill, which the Zoom plugin for Claude provides for triaging broken Zoom integrations, ends its `SKILL.md` with a list of three related skills. They are `debug-zoom-integration`, `setup-zoom-oauth` and `design-mcp-workflow`. The plugin's README describes the second of these, available as the slash workflow `/setup-zoom-oauth`, as choosing the auth model, scopes and redirect flow for a Zoom app.